**Q: I'm new to Anthropic's small-business plugin. Is there a full walkthrough showing what its social media skill does for a business?**

Yes. The social-content-engine skill in the small-business plugin, published in the GitHub repository anthropics/knowledge-work-plugins, includes a worked example called `okonkwo-campaign.md`. It sits at `small-business/skills/social-content-engine/reference/examples/okonkwo-campaign.md`.

The example follows a sample business, Okonkwo Mechanical, an HVAC company with four techs run by Ray Okonkwo. It shows a July social media run in three main parts: building the content calendar, generating designs in Canva, and writing copy in the owner's voice. The run begins when the owner says, "We've gone quiet on Facebook. Can you get us posting again?"